An "invalid webhook signature" error is one of the common errors listed in the partner-built Zoom plugin's guide "Meeting Details with Event Subscription". The guide attributes it to a wrong secret or a modified payload, and its solution is to verify that WEBHOOK_SECRET matches the app configuration. In the guide's complete example, the secret is read from `ZOOM_WEBHOOK_SECRET` and used to compute the signature expected in the `x-zm-signature` header:

```javascript
const signature = req.headers['x-zm-signature'];
const timestamp = req.headers['x-zm-request-timestamp'];
const payload = `v0:${timestamp}:${JSON.stringify(req.body)}`;
const expected = `v0=${crypto
  .createHmac('sha256', process.env.ZOOM_WEBHOOK_SECRET)
  .update(payload)
  .digest('hex')}`;
```